`user.message` serves as the resume signal for dynamic workflow runs after a `user.interrupt` in Claude Managed Agents (beta). The client writes a message asking the agent to continue its runs:

```text
Continue your workflow runs.
```

After an interrupt the runs might wait for exactly this message. If the session is `idle` with `budget_reached`, the budget has to be raised or removed beforehand, or the message returns 400.